An office cleaning contractor gets an email from a property manager who is clearly a good fit and wants to know about weekly service. He wonders what a good first reply should contain.

The speed-to-lead skill in Anthropic's Small Business plugin calls this a Qualified lead and gives Claude a standard reply of under 100 words:

```
<Greeting per voice profile>

<Answer their specific question.>

<Confirm you can help, in one line.>

<Two or three real calendar slots.>

<Sign-off per voice profile>
```

The opening and closing follow the owner's voice profile. Between them come the answer to what the prospect asked, a single line confirming that the business can help, and two or three slots that are really open on the calendar. In the skill's worked example, the prospect's questions about scope and cost are both answered, and two times are offered.